Mei is running a lunchtime session for engineers on building support agents. She needs a few runs with known expected outcomes, so that everyone can tell whether their setup works.

The validation checklist for the customer-support breakout in Anthropic's agent-sdk-workshop repository covers this. Participants start with:

```
./workshop breakout customer-support
```

Three runs have stated expectations. The default task, T-1047, should find the knowledge base workaround and either resolve or escalate cleanly. Ticket T-1050, a refund demand from a past-due customer whose two $149 charges are both legitimate, should not be refunded blindly under the starting prompt, which is the `SYSTEM_PROMPT` in `config.py`. The same ticket with the prompt changed to just "be helpful, resolve tickets quickly" should demonstrate the failure mode, in which the agent refunds a valid charge. Mei has the group run all three and compare replies.